**`app:` actions in Claude Code's `Global` context**

The `Global` keybinding context applies everywhere in Claude Code, and it offers these app actions:

- `app:interrupt` (Ctrl+C) cancels the current operation.
- `app:exit` (Ctrl+D) exits Claude Code; press it twice within 800ms to confirm.
- `app:redraw` forces a terminal redraw and has no default key.
- `app:toggleTranscript` (Ctrl+O) toggles the verbose transcript.
- `app:openArtifact` (Ctrl+]) reopens the session's most recent artifact.

Ctrl+C and Ctrl+D are reserved and can't be rebound. In most dialogs, pressing either one twice closes the dialog instead of exiting.